**My lead wants a "no-op baseline" row in our Claude eval results. Why spend time scoring something that doesn't even try?**

That row tests the eval, not a model. A trivial baseline is a system that does no real work: a no-op does nothing, and a majority-class predictor always returns the most common label. Neither solves the task, so neither should score much better than chance.

When one of them lands well above chance, the eval is partly measuring an annotation artifact, a surface pattern that earns points without the task being solved. Question length, keywords and option order are typical examples. Part of any score that a Claude model earns on that eval could then come from the pattern, so find the artifact before you compare models or prompts.